A developer is building a table to hold diagnosed ledger mismatches and needs to know which columns to create. Her data will come from the break-trace skill, part of the GL Reconciler plugin in Anthropic's anthropics/financial-services repository, which traces a break between the general ledger and the subledger to its source.

For each traced break, the skill has Claude return a JSON object with five fields:

```json
{
  "key": "...",
  "root_cause": "one sentence as above",
  "owner": "ops | reference-data | accounting | upstream-system",
  "expected_clear_date": "YYYY-MM-DD or null",
  "action": "monitor | adjust | raise-ticket | suppress"
}
```

`root_cause` holds a single sentence in the form "⟨side⟩ ⟨did what⟩ because ⟨reason⟩". `expected_clear_date` is a date written as YYYY-MM-DD or null, so her date column has to accept empty values.